**A last check before an irreversible step**

Just before a custom tool drops a database table, it should confirm that its call has no result yet. A Claude Managed Agents client with async tools can answer that question if it collects IDs from four result events. It takes `custom_tool_use_id` from `user.custom_tool_result`, `tool_use_id` from both `agent.tool_result` and `user.tool_result`, and `mcp_tool_use_id` from `agent.mcp_tool_result`. The same collection lets the event loop ignore calls that are already answered. The Python reference client names it `closed`.

```python
def run_custom_tool(call):
    if call.id in closed:
        raise RuntimeError("call already has a result")
    ...  # the step that can't be undone
```